Deciding whether a finished turn may proceed takes four questions when Claude streams through the beta `client.beta.messages.toolRunner` in TypeScript. First, was the turn a `refusal`? If so, break. Second, did it finish with `end_turn` while holding a `tool_use` block? Break again. Third, does it hold a `tool_use` block under any reason besides `tool_use` or `pause_turn`? Throw. Fourth, is the reason `schema_enforcement_failed`? Throw as well. Four negative answers let the runner carry on normally. Every question reads the `stop_reason` field of the message returned by `messageStream.finalMessage()`.